A gardening advice service keeps one conversation per customer for a whole growing season, and the older parts have already been summarized by the API. Its developer estimates each conversation's size by dividing characters by a guessed constant, which cannot say how much the summaries changed.

The Claude API's token counting endpoint reports both figures for threshold compaction, the beta feature that replaces older context with a `compaction` block holding a summary. In the Python SDK, the call takes the beta header and the same edit used for chat requests:

```python
count_response = client.beta.messages.count_tokens(
    betas=["compact-2026-01-12"],
    model="claude-opus-5-6",
    messages=messages,
    context_management={"edits": [{"type": "compact_20260112"}]},
)

current = count_response.input_tokens
original = count_response.context_management.original_input_tokens
```

`input_tokens` holds the current count, with existing `compaction` blocks applied. The original count sits in `context_management.original_input_tokens`. Counting reads the summaries already in `messages` and triggers no new compaction.